**Five terms that Claude administrators meet in access and data discussions**

The entries below note which setting each term belongs to: a Claude Console organization (for building with the Claude API), a Claude Enterprise organization (for Claude apps such as claude.ai), or a cloud platform.

**Enterprise Admin API key.** A credential that manages a Claude Enterprise organization. Its reach is set by its scopes: the key works through the APIs those scopes cover.

**Compliance API.** The API that reads records for audits. A Claude Console organization can use it to read activity records, known as the Activity Feed, with a Console Admin API key, the admin-created key that manages the whole organization. Order matters here, because the key must be one created after the Compliance API was turned on.

**Service account.** In a Claude Console organization, an identity that represents a program rather than a person. Two kinds of code act as a service account: code that uses Workload Identity Federation, and code that uses a service account key.

**Data residency.** In a Claude Console organization, the control over two locations: where inference runs and where data is stored. It answers questions of place. How long Anthropic keeps data, including zero data retention, is a separate topic called data retention.

**Identity and access management (IAM).** An example of a cloud account's own access controls. When a company uses Claude on a cloud platform, those controls determine who can use Claude, so a question about access there is settled in the cloud account.